Breweries use a fermentation tracking app in which Claude writes and runs small programs to analyze gravity readings. The analysis worked until the developer switched one brewery over to paying for its own usage. Now those calls return a 400.

The switch turned on Linked billing, a beta feature of Claude Platform OAuth that bills Messages API requests to a customer's own Claude organization. A request that bills a customer can't use billable code execution features, and the Claude API refuses the combination with a 400. The fix is to send the analysis calls as ones that the app's organization pays for, by setting `bill_to` to `self`. The brewery's ordinary Messages API requests can still be billed to it. The fix doesn't apply to an organization that Anthropic has limited to billing customers, since it must bill every model request to a linked customer.